**Q: We build an MCP host and are looking at rendering interfaces supplied by servers. Is sandboxing them just a recommendation in MCP Apps?**

It is a requirement. MCP Apps is an optional extension to the Model Context Protocol for delivering interactive user interfaces from servers to hosts, but its security model, as set out in SEP-1865 (created 2025-11-21), makes iframe sandboxing mandatory. A host that supports the extension runs the UI in a sandboxed iframe. The model's second part is auditable communication between that UI and the host, which takes place over standard MCP JSON-RPC. SEP-1865 does not reflect protocol changes made after finalization, so take your authoritative security requirements from the current MCP specification and its changelog.